Plain hash literals are enough to describe the text blocks of a system prompt when calling the Claude API from Ruby; the SDK accepts them through its `OrHash` type alias. The spelling of the keyword needs more care. A name without decoration would shadow `Kernel#system`, so the Anthropic Ruby SDK appends an underscore, and the array of blocks is passed as `system_:`.

```ruby
blocks = [{ type: "text", text: instructions }]

client.messages.create(
  model: :"claude-opus-5-6",
  max_tokens: 16000,
  system_: blocks,
  messages: [{ role: "user", content: "List the open questions" }]
)
```